Raúl has blocked out Friday afternoon to get his US K-12 charter school's staff onto Claude. Earlier software rollouts stalled halfway because he lacked a login that belonged to another department, so this time he wants a checklist first.

To set up a Claude for Teachers organization, the free Claude Enterprise organization for a school or district, an authorized administrator needs four things:

- a school or district email address
- a document showing their role, such as an employee ID
- access to the domain's DNS records
- access to the identity provider

The application must be made from the school email address. DNS access is used to publish a TXT record that verifies the email domain. The identity provider is connected when setting up single sign-on (SSO) and automatic account creation. If a colleague or vendor holds the DNS or identity provider login, Raúl should arrange access before Friday.